**Q: Funny one. My dashboard counts refusals in Claude Managed Agents by adding one for each idle event that shows a refusal. In sessions with async tools the numbers look inflated, as if one refusal were logged twice. Am I imagining it?**

Probably not. When a Claude Managed Agents session uses async tools, later idle events can repeat a refusal. The `session.status_idle` event is what reports a refused turn, but seeing `refusal` on such an event doesn't guarantee that a new refusal just happened. It may be an earlier one showing up again.

A counter that increments on every matching idle event can therefore overcount in those sessions. The same caution applies to alerts or retries triggered from that event. The script and thread rules for async tools govern this repetition, so consult them before deciding how to deduplicate.